YAML frontmatter in `SKILL.md` carries the metadata of an Agent Skill, a package of instructions and optional resources for Claude. Every Skill requires this file, and the frontmatter must supply both `name` and `description`:

```markdown
---
name: your-skill-name
description: Brief description of what this Skill does and when to use it
---
```

Three format rules apply to `description`: it cannot be empty, it cannot exceed 1,024 characters, and it cannot contain XML tags. There is also a content rule. The text must cover what the Skill does and when Claude should use it.